Send it once, or repeat it unchanged on every turn? For prompt caching settings in a Claude Messages API message thread (beta; a conversation kept on the server for a short time), the answer depends on where the setting sits. A cache marker placed on the system prompt or on tools goes out a single time, in the thread's first (create) request, since `system` and `tools` are not sent afterward. A marker at the request's top level must match across all requests, and a mismatch is rejected as a 400 `thread_fingerprint_mismatch`. Both placements use the same field name, `cache_control`.